**Worked example: reporting receivables and expenses from partial payloads**

This example follows the rules in "Absent is not zero" (`small-business/shared/absent-is-not-zero.md`), a file shared by the skills of Anthropic's Small Business plugin, using two cases that the file records.

*Receivables.* An aging report, which lists what customers owe by how overdue it is, comes back truncated to the top 10 and adds up to USD 25,907. A constrained or paginated call describes its own slice and never the whole, so this number cannot stand as the book total. The skill has two acceptable paths: take the total from something unconstrained, such as a balance-sheet line or a full count, or label the figure as partial. The true total in this case was USD 37,055, and the truncated list had dropped the only 91-day debt.

*Expenses.* A P&L payload carries a summary and the rows it was computed from. The summary omits expenses and implies a 100% gross margin. The rule is to total the rows whenever both are offered, since several connectors ship summaries that contradict their own rows. Here the rows held USD 984,591 of expenses. Detail on this kind of contradiction is kept in `quickbooks-report-traps.md`, one of two connector-specific companion files; the other, `gmail-inbox-traps.md`, handles label queries, machine noise and credentials.

*The report.* The owner needs to know which numbers to trust and does not need the mechanism. The file's model wording is:

> "Your books show USD 37,055 owed across 20 customers. One account, Pearl Street Bistro, is 91 days late at USD 467 — that is the only genuinely old debt."

Had a figure been impossible to determine, the skill should have said that and stopped. The file ranks a fabricated zero below silence, because owners act on these outputs and forward them to banks, boards and accountants.